Ingrid is building an internal dashboard that logs each plugin upload, and she needs to know which columns can be empty.

Create Plugin Version in the Claude Enterprise Plugins API responds with a `BetaPluginVersion` object. Four fields are not nullable: `type` (always `plugin_version`), `id`, `plugin_id`, and `created_at`, an RFC 3339 timestamp.

The remaining fields may be null:

- `components`: what the version contains, null when not enumerated.
- `content_scan`: null when the version has not been scanned.
- `created_by`: the uploader, null when not recorded.
- `description` and `display_name`: null when the manifest declares none.
- `manifest_version`: the manifest's `version`, normalized for display.
- `reach`: `remote`, `privileged`, `contained`, or null.
- `release_notes`: null when none were supplied.

Ingrid makes those eight columns nullable in her table.